A restaurant reservation agent gives `claude-sonnet-5-6` tools for holding tables. One turn ends unfinished with tool calls in it and no token, and the developer plans to send a follow-up message asking Claude to carry on.

For Resumable Messages (Claude Platform beta, header `resumption-2026-10-08`), the turn must be prepared first. Every `tool_use` block, which is Claude's call to one of the app's tools, needs a matching `tool_result`, and those results go at the start of the new `user` message, ahead of the follow-up text. Skipped calls are the exception and get no result.

A refusal changes what goes in the results. In that case the agent must not run the calls, so no table is held, and it sends error results for them.